# Dates that decide what a Console Admin API key can do

A Console Admin API key, recognizable by its `sk-ant-admin01-...` prefix, is one of the two credential types used with the Claude Compliance API. Its usefulness depends on timing in three separate ways.

The first concerns the Activity Feed, `GET /v1/compliance/activities`, which accepts `read:compliance_activities` or `read:org_audit`. An Admin API key that was created while the Compliance API was not enabled for the organization does not carry `read:compliance_activities`, and the feed rejects it with a 403 `permission_error`. Two remedies exist: an Admin API key that does carry the scope, or a new Compliance Access Key (`sk-ant-api01-...`) that includes it.

For one kind of customer, only the first remedy is open. A standalone Claude Console organization, meaning one without a parent organization, is unable to create Compliance Access Keys. It reaches the Activity Feed with an Admin API key made while the Compliance API was enabled.

The second timing rule belongs to the Safety Cases API. Requesting Safety Cases takes an Admin API key created while that API is available to the organization, and a key that predates availability receives a 403. This explanation does not extend to every 403 on that API, since reading a flagged message can be refused for other causes and with other messages.

The third date lies at the end of the key's life. Once an Admin API key's expiration date passes, requests fail with a 401 reading `API key has expired.`, and the fix is to create another key. Compliance Access Keys differ here, because no expiration date is set when they are created.